**Fastest way to get the Claude Agent SDK workshop running?**

Setup for anthropics/agent-sdk-workshop, which uses the Python Claude Agent SDK, is designed to reach first output in under 2 minutes. There are four steps. Clone the repo, run `pip install`, copy the example environment file, and launch the demo:

```
cp .env.example .env
# paste your API key into .env
./workshop demo
```

The key belongs in `.env`, the copy you just made, and not in `.env.example`. `ANTHROPIC_API_KEY` is the only external key the repo uses. To catch setup mistakes ahead of the timed exercises, run `./workshop check`.